The Main rivals table of the asset-comps skill, in Anthropic's anthropics/life-sciences repository, compares drugs in these columns: stage in the indication (with region) and next milestone; efficacy on the endpoint that matters, with trial and population; safety; dosing and route; and timing against the subject asset, the drug being assessed. Timing is given as ahead of, level with or behind it in development, taken from `timeline` in findings.json. It places drugs by development timing only, never by efficacy or safety. A cell reads "Not publicly available" only where findings.json does.